Preserved thinking's prefix check on the Claude API compares replayed thinking blocks with the conversation that produced them, so it needs at least one such block in the request. A captured request can lack one for three reasons. It may be the first request of its conversation, which replays nothing by definition. An adaptive-thinking model may have answered a short turn without producing a thinking block. Or the harness, the application code that assembles requests, may strip thinking before sending.